Which task should a trial start with? A department head at a regional bank has a shortlist that includes an unusual, high-profile transaction and several routine write-ups her staff produce every week. Anthropic's Claude adoption roadmap for financial firms points her to the routine items. It advises piloting Claude on work that is document-heavy and standard-shape, and it says to avoid piloting Claude on novel or high-stakes work.

Anthropic gives examples for both sides of a firm. In the front office, a pilot might cover the first draft of a research note, a pitch book section or a credit memo. In the back office, it could be a KYC (know your customer) file review, a regulatory filing or a claims summary. She removes the unusual transaction from the list and chooses first drafts of credit memos for the pilot.